A maintainer's issue-triage bot reaches GitHub through an MCP server, and each call stops for approval. The maintainer has explicitly asked for fewer interruptions.

In Claude Managed Agents, MCP toolsets default to `always_ask`. Switching one to `auto` lets the server evaluate each call and run, deny or pause it. The agent declares the server in `mcp_servers` and adds an `mcp_toolset` to `tools` whose `mcp_server_name` matches the declared name:

```json
{
  "name": "Ops Agent",
  "model": "claude-opus-5-6",
  "mcp_servers": [{ "type": "url", "name": "github", "url": "https://mcp.example.com/github" }],
  "tools": [
    {
      "type": "mcp_toolset",
      "mcp_server_name": "github",
      "default_config": { "permission_policy": { "type": "auto" } }
    }
  ]
}
```

The trade-off is that `auto` lets calls to a third-party service run with no one reviewing them. Unless the user asks for fewer approvals, an `mcp_toolset` should stay at its default.